**How much parallelism to use when measuring latency**

Pushing an eval runner to its maximum parallelism is the wrong setup when the run's timings are the result being measured. If a developer is comparing configurations of a Claude API app to find the faster one, every timed pass should run the same chosen number of tasks at once. Latency-focused eval hill-climbing calls this a fixed concurrency, and it takes the place of a maxed-out one.